Two urgent problems turn up for the same business-owning family, one small and one enormous, and a third account can't be checked at all because its records never arrived. The lead advisor wants the list in a sensible order with nothing hidden.

For ordering, the estate-and-tax-brief skill in Anthropic's Claude for Financial Advisors plugin tells Claude to use judgment on dollar size and consequence within each priority tier (High, Medium or Low). Its illustration is a $50k titling gap and a $5M unfunded trust: both are "High" by category, but the advisor should see the larger one first. For the unchecked account, the instruction is to be explicit. When a comparison can't be made because estate-plan data or account data is missing for that account or trust, Claude is told to say so in the brief and not to drop the item silently.